Hallucination and sycophancy are the two ways an AI's answer goes wrong, according to a short video on Claude Academy. A person who wants to see both failure types presented, in the context of answers that sound confident, look well-organized and may even carry citations, can watch the tutorial that covers them, which is titled "Can you trust what AI tells you?"